# Forum answer: "Which beta header and tool name does computer use need?"

> I'm calling the Claude Messages API from Python with `claude-opus-5-6`. What beta header turns on computer use, and what `name` goes on the tool? Also, can I reuse my concurrent tool runner?

With `computer_toolset_20260801` you need neither a header nor a name. Put the entry in `tools` and send a prompt that calls for desktop interaction:

```python
import anthropic

client = anthropic.Anthropic()

response = client.messages.create(
    model="claude-opus-5-6",
    max_tokens=1024,
    tools=[{"type": "computer_toolset_20260801"}],
    messages=[{"role": "user", "content": "Save a picture of a cat to my desktop."}],
)
print(response)
```

The beta header you may be thinking of belongs to earlier tool versions. Claude Opus 4.7, Claude Opus 4.6, Claude Sonnet 4.6 and Claude Opus 4.5 support computer use only through `computer_20251124`, which requires one. In the other direction, some models, such as Claude Opus 5.5 on the Claude API, accept only the toolset and return a 400 error for earlier versions.

Other tools are optional. The two that Claude typically uses next to computer use do take a `name` beside their `type`:

```python
{"type": "bash_20250124", "name": "bash"}
{"type": "text_editor_20250728", "name": "str_replace_based_edit_tool"}
```

The toolset entry stays `type` only, even when it shares the array with them.

Your concurrent runner will not fit. Claude can plan a few desktop steps, for example a click, some typing and then a screenshot, and return them together in one response. This is a batch action. Its response shape matches parallel tool use, and the one difference is on your side: the blocks must be executed in sequence rather than at the same time.

Note that the computer use tool isn't currently available in Claude Managed Agents.